**Knowledge Workers and Builders: Two Uses of the Salesforce MCP Server Compared**

The Claude marketplace listing for the Salesforce connector describes the Salesforce MCP Server from the viewpoint of two groups, knowledge workers and builders. The table sets the listing's claims about each side by side.

| | Knowledge workers | Builders |
|---|---|---|
| Activities named | Asking about pipeline, summarizing cases, creating campaigns, drafting updates, reasoning across accounts, opportunities and more | Configuring and customizing Salesforce |
| What the listing stresses | The work is grounded in real Salesforce data | The builders' teams move faster |

The difference lies in what each group acts on. A knowledge worker deals with business content: a pipeline to ask about, cases to condense into a summary, a campaign to create, an update to draft. The listing leaves the range open, since the reasoning it describes spans accounts, opportunities "and more." A builder acts on Salesforce itself, changing how it is configured and customized so that a team can work more quickly.

A single tool list appears on the listing for the Salesforce connector. It holds five entries, which are `describe`, `discover`, `dispatch`, `dispatch_readonly` and `display_widget`.

Someone who wants a summary of cases or an answer about opportunities fits the first column of the table. A person whose job is to set up or tailor Salesforce for colleagues fits the second.